**Where does Cafeteria's data actually come from? I assumed it was scraped from social media.**

That is not how Cafeteria describes it. Cafeteria collects answers directly from young consumers, a group it calls Gen Next, by running short question sessions in the Cafeteria app. The responses that the Cafeteria connector for Claude lets you query are those app answers. When a brand or research team asks Claude through the connector which products or shows get mentioned, the counts and sample responses come from what Gen Next respondents said in those sessions, restricted to the responses the team's organization has access to.